**Organization-wide activity over a date range**

An administrator who wants a view of activity across an entire organization, covering a span of dates instead of one day, has a dedicated call in the beta organization Analytics API of the Claude platform. The call is an HTTP GET request named Get Activity Summaries, and its path ends in `/summaries`:

```
GET /v1/organizations/analytics/summaries
```